**How to run a task with Claude Managed Agents, from setup to history**

Claude Managed Agents is a pre-built agent harness from Anthropic. It is in beta, and its beta header value is `managed-agents-2026-04-01`. A raw HTTP request to a Managed Agents endpoint carries the header below, unless the feature being called has its own header instructions:

```
anthropic-beta: managed-agents-2026-04-01
```

Work through the task in this order.

1. **Create the agent.** Specify which model to use, the system prompt, and the tools, MCP servers and skills it may draw on. Save the ID, because this step is done once and later sessions reuse the agent through that ID.
2. **Create the environment.** This configures the location where the agent runs, either a cloud sandbox or a self-hosted one.
3. **Start a session.** A session is a running instance of the agent, launched with references to the agent and the environment.
4. **Send events and read the stream.** Events are the messages exchanged between your application and the agent. Post the user's request as an event, then consume the results over server-sent events (SSE) while Claude calls tools autonomously.
5. **Steer or interrupt.** If the agent needs guidance partway through, send another user event while it is still working. If it should change direction, interrupt it.

The live stream is not the only record of what happened. The Managed Agents service stores the event history of the session, and your application can retrieve all of it. That is helpful when you want to review which tool results and status updates led to the final output.